**Terminal coding help for people on a Team or Enterprise plan**

Developers whose access to Claude comes through a Team plan or an Enterprise plan can bring Claude into the terminal for coding. The tool for this is Claude Code, which writes, reviews, and ships code with them. Support is therefore not confined to Pro, Max, and Ultra: when the question is whether Team or Enterprise works with Claude Code, the answer for each is that it does.